**A second trigger for the "several Claude workspaces" refusal**

"This channel is shared among several Claude workspaces, so Claude cannot respond here." is Claude Tag's refusal for Slack channels shared across Enterprise Grid workspaces paired to different Claude organizations. It has another trigger as well: Claude declines with it when it can't confirm that the workspaces sharing the channel belong to one Claude organization. Seeing the message therefore doesn't prove that different organizations are involved.